For Claude Haiku 4.5, a return to self-hosted Claude Managed Agents 0.16.x or earlier puts a ceiling on session history. On those releases, a Claude Haiku 4.5 session holding more than 200,000 tokens of history ends permanently at its next turn. Operators leaving 0.20.0 for such a release should complete any task that they need from long Claude Haiku 4.5 sessions first, while 0.20.0 is still running.